Moving an agent from a throwaway browser to any other browser calls for two preparations under the beta browser toolset of Anthropic's Python and TypeScript SDKs. First, URLs go unchecked by the SDK until you supply the rule for them, so write a URL policy. Second, consider which accounts hold data or allow actions that you wouldn't give Claude, and run the driver with a browser profile that isn't signed in to any of them.